Celebrating her company's new listing, a sales director named Brooke tells her team that they are now effectively Anthropic's partner and can put Anthropic's logo on the pitch deck. Her developer, who submitted the plugin, has to correct her on both counts. The Anthropic Software Directory Terms state that inclusion of software in one or more Directories (any Anthropic directory, repository, surface, or similar offering) does not create any partnership, employment, or agency relationship between the submitter and Anthropic. The company is therefore not Anthropic's partner, employee or agent by virtue of the listing. Inclusion also grants no rights to use Anthropic's name, trademarks, or intellectual property, so the listing gives Brooke no permission to use the logo. This holds for every kind of listed item, including MCP servers, Skill folders, plugins, and apps.